Prefilled assistant turns, thinking budgets, forced tool use, and sampling parameters such as `temperature` all draw errors from Claude Sonnet 5.6 on the Messages API, and thinking stays on even for requests that omit it. Each token costs less than before, yet a given text counts as roughly 30 percent more tokens. Developers face this combination when their starting model is Claude Sonnet 4.5, ID `claude-sonnet-4-5`, or Claude Sonnet 4, ID `claude-sonnet-4-20250514`.